Raw tool output is not always what Claude should receive: it may need reformatting, or it may be worth caching with prompt caching. Both goals are met by modifying tool results in the tool runner, the beta helper in the Claude API SDKs that executes tools and manages the request/response cycle. For caching, the edit attaches `cache_control` metadata to the result. Check your language first. Python and TypeScript give you the result to edit, Go cannot reach the enclosing `tool_result` block, and C# does not currently let you change results before they are appended.